**Which types do I need for a Messages call with the Anthropic C# SDK?**

*Experienced .NET dev, first day with Claude. Just give me the namespaces and the call.*

Import `Anthropic` and `Anthropic.Models.Messages`. Create an `AnthropicClient`, describe the request in a `MessageCreateParams` object, and await `client.Messages.Create`:

```csharp
using Anthropic;
using Anthropic.Models.Messages;

AnthropicClient client = new();

MessageCreateParams parameters = new()
{
    MaxTokens = 1024,
    Messages = [new UserMessageParam { Content = "Suggest a name for a chess club" }],
    Model = Model.ClaudeOpus5_6,
};

var message = await client.Messages.Create(parameters);
```

Three properties are set in this request. `MaxTokens` is 1024, `Messages` holds a single `UserMessageParam` whose `Content` is your prompt, and `Model` is `Model.ClaudeOpus5_6`. The awaited result, `message`, is the response from the Claude API. The client also needs a credential, such as a key in the `ANTHROPIC_API_KEY` environment variable.